**My Claude prompt goes: persona, product specs, today's date, the shopper's cart, then their question. Which of those five gets the cache marker?**

The product specs, assuming persona and specs are the same for all the requests you want to share a cache. In Claude prompt caching, `cache_control` belongs on the last block whose prefix (that block plus everything before it) is identical across those requests.

The date is a timestamp, the cart is per-request context and the question is the incoming message. Together they form the varying suffix. Set the breakpoint at the end of the static prefix and leave the varying blocks unmarked. A marker on the cart or the question would pull changing content into the cumulative hash, producing a different hash whenever that content differs.